**Create Skill and List Skills**

Create Skill and List Skills are two endpoints of the Claude platform's Skills API that share one path, `/v1/skills`. The HTTP method tells them apart. Create Skill is called with **POST**, and List Skills is called with **GET**. Neither path contains a `{skill_id}` placeholder, unlike the paths of the Skills API's other endpoints.

```
POST /v1/skills    Create Skill
GET  /v1/skills    List Skills
```